# Pre-merge checklist: two-part features in the Claude API Java SDK

Several Claude API features take two separate pieces of Java code, and a change that includes only one of them is unfinished. Check both halves before merging.

| Feature | Client path | First half | Second half |
|---|---|---|---|
| User profiles | `client.messages()` (non-beta) | `client.userProfiles().create(...)` | `.userProfileId(id)` on `MessageCreateParams` |
| MCP connector | `client.beta().messages()` (beta) | `.addMcpServer(...)` | `.addTool(BetaMcpToolset.builder().mcpServerName(...).build())` |
| Programmatic tool calling | `client.messages()` (non-beta) | `.addAllowedCaller(Tool.AllowedCaller.CODE_EXECUTION_20260120)` on the tool | `.container(response.container().get().id())` on the next request |
| Cache diagnostics | `client.messages()` (non-beta) | `.previousMessageId((String) null)` on the first turn | `.previousMessageId(previous.id())` on later turns |

- [ ] **User profiles.** The id sent with the message is the one that the profile call returned. Besides `create`, `client.userProfiles()` offers `.retrieve(id)` and `.list()`.
- [ ] **MCP connector.** Both calls sit on the same request, and that request's `MessageCreateParams` is imported from `com.anthropic.models.beta.messages`.
- [ ] **Programmatic tool calling.** The code uses `CodeExecutionTool20260120`, `Tool` and `ContentBlockParam`. The follow-up request takes its container id from the earlier response.
- [ ] **Cache diagnostics.** The opening turn reads `.diagnostics(DiagnosticsParam.builder().previousMessageId((String) null).build())`. The cast to `String` stays in place, since removing it makes the call ambiguous. The cached block carries a `CacheControlEphemeral` marker.